# Worked Example: Reading an Official MCP Extension's Address

The address of an official Model Context Protocol (MCP) extension shows much of the structure that SEP-2133 (created 2025-01-21) laid out for these optional additions to the protocol:

```
https://github.com/modelcontextprotocol/ext-auth/blob/main/specification/stable/oauth-client-credentials/2026-07-28/oauth-client-credentials.mdx
```

**`modelcontextprotocol`** is the MCP GitHub organization, the home of official extensions, which MCP maintainers develop and recommend. Identifiers of official extensions carry the `io.modelcontextprotocol` vendor prefix, and this one is `io.modelcontextprotocol/oauth-client-credentials`.

**`ext-auth`** is an extension repository, marked by the `ext-` prefix. Such a repository collects the extensions for one area, here auth. Transport and financial services are other possible areas, and `ext-apps` is another existing repository. Whether to create one is up to the core maintainers.

**The rest of the path** leads to the extension itself, which is a versioned specification document inside the repository.

On opening a document like this, a reader can expect the normative language of the core specification, since extension specifications MUST use BCP 14, RFC 2119 and RFC 8174 terms. The wording SHOULD be such that the text could pass as part of the core specification. An extension may also have settings, which travel in client/server messages and allow fine-grained configuration.

Someone with feedback can look for the associated working group or interest group. Official extensions SHOULD have one to steer development and collect community input.

SEP-2133 is a finalized historical record, and the current MCP specification and its changelog hold the authoritative requirements.